Event order is different in a Claude Managed Agents session with async tools (beta, select models). Because the agent continues while a call runs, events from its other work can land between a tool call and that call's result. The client must answer each call that waits on it, meaning a call that needs a confirmation or a result from the application, when the call's event arrives. A client written earlier might need an update to do this.